A tool that turns oral-history interviews into book chapters sometimes returns a chapter that ends mid-sentence. No error was raised, and the output is shorter than the limit the developer set.

The response's `stop_reason` tells the story. A value of `model_context_window_exceeded` means that generation ran into the context window, the total space for input and output. The Claude API accepts a request even when its input plus `max_tokens` is larger than the window, so the shortfall shows up only when generation reaches the limit. Thinking adds to the pressure: the current request's thinking uses the window, and so does earlier thinking on a model that keeps it. The tool should check for that stop reason, and use token counting to measure each conversation before sending it so oversized ones are caught early.